The comps-analysis skill in Anthropic's financial-services repository has Claude run several checks before a comparable company analysis is delivered. Units must be clearly labeled (millions/billions). The date stamp must be current, in the form "As of [Date]". Sanity checks must pass, meaning that margins are logical and multiples are reasonable. Formula auditing must show no errors such as `#DIV/0!`, `#REF!` or `#N/A`.